**A pairing session: citations when Claude's tool does the lookup**

Two engineers were building a Go service on the Claude API that answers questions about a city's recycling rules. Claude calls a tool named `lookup_rules`, the service runs the query, and the service sends the outcome back as a tool result.

**Junior:** I've only seen `search_result` blocks placed in the user's message. Our text doesn't exist until Claude calls the tool. Do we lose citations?

**Senior:** We keep them. A `search_result` block is how you hand Claude text from your own retrieval so the answer can cite it, and the API takes these blocks in two places: a user message or a tool result. We return what `lookup_rules` finds as `search_result` blocks inside the tool result.

**Junior:** What describes each hit?

**Senior:** In the Anthropic Go SDK the struct is `anthropic.SearchResultBlockParam`. One hit looks like this:

```go
&anthropic.SearchResultBlockParam{
    Source:    "https://city.example.com/recycling/glass",
    Title:     "Glass collection",
    Content:   []anthropic.TextBlockParam{{Text: "Rinse jars and remove the lids."}},
    Citations: anthropic.CitationsConfigParam{Enabled: anthropic.Bool(true)},
}
```

`Source` and `Title` are both strings. The first tells where the passage came from, so we fill in the page address. The second names the passage, so we use the page heading.

**Junior:** And I read the citations from that `Citations` field afterward?

**Senior:** That one is the request-side switch, and it enables the feature. The name appears again on the response. Walk `response.Content`, pick out each `anthropic.TextBlock`, and read its `Citations`. The cited text arrives there, and that includes text cited from a tool result.